`Shift+Enter` changed meaning in agent view's dispatch input in Claude Code v2.1.248. Agent view is the research-preview screen opened with `claude agents`, and its dispatch input is where a prompt starts a new background session. From that release the key inserted a newline, matching the main prompt; previously it dispatched and attached. `Ctrl+Enter` took over dispatching and attaching immediately, but only in terminals where the `?` overlay lists `ctrl+enter to start and open`. Shortcuts may change while the preview continues.